**Commands that would run outside an isolated session's worktree**

A Claude Code session isolated in a worktree isn't allowed to run a command in the main checkout, nor in a different worktree nested inside the main checkout. If Claude attempts it, the worktree isolation checks refuse the command and give Claude instructions for continuing, so you can leave it alone. The refusal identifies this case by saying that the working directory `resolved to the shared checkout` (its term for the main checkout) or that it `is in a different worktree`.